Nine tools are permitted during plugin-dev's guided workflow for creating a Claude Code plugin: Read, Write, Grep, Glob, Bash, TodoWrite, AskUserQuestion, Skill and Task. A user may also describe the intended plugin when starting the workflow, though this is optional, and the text is picked up by this line:

```
**Initial request:** $ARGUMENTS
```

The tool list is the `allowed-tools` field, and the optional description is announced by the `argument-hint` field. Both fields sit in the frontmatter of `plugins/plugin-dev/commands/create-plugin.md`, the file behind `/plugin-dev:create-plugin` in anthropics/claude-plugins-official.